**What role does Cloudflare play in MCP tunnels, and is it limited in what it does with what it sees?**

Cloudflare provides the outbound transport for MCP tunnels on Claude Platform and acts as a subprocessor for the research preview. MCP request and response payloads are unreadable to it. What it does receive is connection metadata of four kinds: the egress IP address of the host running cloudflared (Cloudflare's open-source connector in your network), a cloudflared host fingerprint, connection timing and byte-volume, and the `*.tunnel.anthropic.com` subdomain assigned to your tunnel. Its use of that telemetry is restricted by Anthropic's agreement with Cloudflare.